Luis is on call and has to push a fix to the staging environment. His team has saved its deployment procedure in Claude Code, and he doesn't want Claude weighing whether his wording was a request. He wants the procedure to start as soon as he presses Enter.

The procedure is a Claude Code skill named `deploy`, and where he writes its name decides what happens. When the name is at the start of the message, Claude Code runs the skill directly:

```text
/deploy staging
```

Position matters here. Had Luis typed plain text first and placed `/deploy` later in the sentence, nothing would run directly, and the name would only give Claude permission to run the skill during its response. For a direct run, the slash and skill name come first.